Long documents, pictures and text in several languages can all turn up in one workload, for example a set of lengthy product manuals with diagrams, written in French and Japanese. Such a job calls for a model that handles long context, processes images and works across languages. Anthropic lists all three as areas where the current Claude models excel, namely Claude Fable 5.2, Claude Opus 5.6, Claude Sonnet 5.6 and Claude Haiku 5.5.